Extended thinking, Claude's feature for reasoning before it responds, should be enabled on the basis of prompt evaluations. The Claude Academy course "Claude with Google Cloud's Vertex AI" recommends this order:

1. Write and test the prompt without extended thinking.
2. Run evaluations to measure accuracy.
3. Check whether results meet your standards after prompt optimization efforts.
4. If they still don't, consider enabling extended thinking as a solution.